"Did my agent fail to create?" asks an engineer building a restaurant reservation helper. He ran this command against his self-hosted Claude Managed Agents server and the first output was a warning:

```bash
ant apply --yes quickstart-agent.md
```

The `ant` CLI reported that it `could not determine the organization and workspace`, along with a `404` error, and he was about to rebuild the whole Docker Compose stack.

No rebuild is needed. On a server you host yourself, `ant apply` prints exactly this warning first and then goes on to create the agent, so the message is expected. He can move to the next step and look up the new agent's ID by its name:

```bash
ant beta:agents list --format raw \
  --transform 'data.#(name=="Quickstart agent").id' --raw-output
```